**Questions and answers: "Could not load credentials" in Claude Code**

**What do these errors look like?**

```text
API Error: Could not load AWS credentials · Could not load credentials from any providers. Check or refresh your AWS credentials and try again.
API Error: Could not load Google Cloud credentials · invalid_grant. Check or refresh your Google Cloud credentials and try again.
```

Both mean that Claude Code found no usable credentials on its machine, so the cloud provider received no request.

**Which part explains the cause?**
The detail after the `·` does. `invalid_grant` reports a revoked sign-in, and `Could not load the default credentials` reports that Google application default credentials are missing. An expired SSO session can show up there too.

**How do I fix it?**
Sign in again with your provider's command and then retry. Examples are `aws sso login --profile myprofile` for AWS and `gcloud auth application-default login` for Google Cloud.

**Is there an exception?**
Yes. The detail `AWS default-chain credential resolve timed out` means that the AWS credential chain hung rather than failed. Follow the troubleshooting steps for that timeout, which begin with running `aws sts get-caller-identity` in the same shell with the same `AWS_PROFILE`.

**How does a program detect the failure?**
The Agent SDK and non-interactive mode (`-p`) report it with the structured error code `cloud_credential_error`.

**Why does my older install report something else?**
Before v2.1.267, the structured code was `server_error` or `unknown`, and the message contained only the detail text after `API Error:`.